When a customer leaves, a bookkeeping app removes that customer's stored login. The removal request succeeds, but weeks later an engineer finds the secret still sitting in the company's own secret store.

On hosted Claude Managed Agents, archiving a vault or a credential purges its secrets. A self-hosted server that uses a secret manager, meaning your own store for vault credential secrets in place of the database, gives a weaker result. If deletion in the secret manager fails, the request to archive or delete still succeeds and the secret can remain.

A successful response therefore doesn't prove that the secret is gone. The engineer should search the server's log for a failed removal that carries the credential's ID, then delete that secret directly in the secret manager.